**Handing an API key to a command-launched MCP server**

Most Model Context Protocol (MCP) servers need credentials before they can reach the external service behind them. When the Python Claude Agent SDK launches a server from a command, you can forward a key or token from your own environment into that server:

```python
import os
from claude_agent_sdk import ClaudeAgentOptions

options = ClaudeAgentOptions(
    mcp_servers={
        "api-server": {
            "command": "npx",
            "args": ["-y", "<MCP_SERVER_PACKAGE>"],
            "env": {"API_KEY": os.environ["API_KEY"]},
        }
    },
    allowed_tools=["mcp__api-server__*"],
)
```

The `env` field does the forwarding. TypeScript writes the same thing as `env: { API_KEY: process.env.API_KEY }`.